Replacing an earlier Claude Desktop ADMX template in Intune, needed to use a setting that only a new template lists, follows this order:

1. Note the values and assignments in the profiles that use the earlier import.
2. Delete those profiles.
3. Delete the earlier import.
4. Import the new files.
5. Create the profiles again.

This matches Microsoft's "Replace existing ADMX files" procedure. Intune doesn't enforce your Claude settings on a device until the new profiles reach it.